The address https://platform.claude.com/cookbook leads to the Claude Cookbook, one of the learning resources for Claude Platform (the Claude API, its SDKs and its tools). What it holds is code: samples and implementations for Claude that are replicable, meaning that a developer can reproduce them. The Cookbook is served on the platform.claude.com domain, under the path /cookbook.